The portfolio-rebalance-review skill in Anthropic's Claude for Financial Advisors plugin needs a saved portfolio for its Step 2b analytics, because the analytics platform reads saved portfolios. Claude is therefore told to list the advisor's saved households and saved portfolios first. Both lists show saved objects only, so accounts synced from the custodian never appear in them. A saved portfolio whose name is not the household's is at most a candidate and is never used without asking, since another client on the same model can hold the same funds.